`github_repository` takes a repository URL and puts that repository on disk for an agent in Claude Managed Agents. Two further fields, `mount_path` and `checkout`, are optional. The token for the repository is supplied later, at session setup, as the `authorization_token`. The mount is filesystem-only, so opening a pull request also requires the GitHub MCP server.